Before an edit to a regulatory-legal profile is saved, the user sees what the setting holds now, supplies a replacement, hears how the change affects things downstream and confirms it. Writing to the config is the last step. Edits are handled singly, without going back through all the questions of the cold-start interview that first built the profile. These are Claude's instructions in the customize skill of the regulatory-legal plugin, in Anthropic's claude-for-legal repository.